`BetaManagedAgentsSessionThread` is the object that the Claude API returns from Get Session Thread, the beta Managed Agents endpoint at `GET /v1/sessions/{session_id}/threads/{thread_id}`. It represents an execution thread within a `session`. A session holds one primary thread and may hold child threads too. In the example 200 response, the object's `type` field has the value `session_thread`.